Details can get lost when several diligence handoffs describe the same pre-closing action. If one handoff fills `guarantor` and a later one fills `notice_deadline`, the checklist row should end up carrying both, because fields are merged, never overwritten. Matching uses the counterparty together with the action type, not the item's freeform name, which means a consent and a release from one counterparty get separate rows. A consent with a replacement-guaranty condition and a notice period keeps all three parts. Claude receives these rules from the closing-checklist skill of the corporate-legal plugin in Anthropic's claude-for-legal repository.